**Q: Same resume logic, same prompt, but our Java client on Google Cloud shows cache writes I can't explain. What should I look at?**

Check which Google Cloud offering you are on. With Resumable Messages (beta, header `resumption-2026-10-08`) on Claude Models on Google Cloud (Google managed), two details of a request can cause another prompt cache write.

One is the order of the request's JSON fields. The other is a change to `max_tokens`, which your Java code sets with `.maxTokens()`. The same setting is `maxTokens` in PHP and `MaxTokens` in C# and Go.

Compare the first request of the turn with the requests that resume it. If the field order or the `max_tokens` value differs, that can account for the extra writes.